**Q: Since it's B2B content, the Brand Voice plugin's LinkedIn example is formal and technical, right?**

No. In the before/after examples of the brand-voice-enforcement skill, part of Tribe AI's Brand Voice plugin for Claude Cowork, the LinkedIn post has formality set at LOW-MEDIUM, described as casual enough for LinkedIn and professional enough for B2B. Technical depth is LOW, so the post focuses on outcomes and stays accessible to any reader. Energy is HIGH, which shows in the short sentences and the bold statistic that opens the post. The setup you have in mind belongs to a different example in the same set: the enterprise proposal executive summary, where formality and technical depth are both HIGH. All of these examples describe a fictional B2B SaaS company.